On release eve, a mobile web developer learns that tests broke somewhere on her branch. She needs to narrow down which runs failed and then find out whether the failing test has a bad record.

The TestDino MCP server, which connects an AI agent to a team's TestDino test data, covers each step. Connection and access comes first: she can validate access and discover organizations and projects. Test run analysis comes next: she can list runs and review failures by branch, commit, author, environment and time range. Test case debugging finishes the job: she can inspect a test case's details, historical failures, retries and artifacts. She asks in natural language, with prompts like these from the TestDino Plugins README:

```text
List failed test cases from the latest run
Debug the failing test case "visual.spec.js" in TestDino
```